# Questions and Answers: Tracking and Limiting Spend Across Claude Platform Workspaces

Workspaces split a Claude Platform organization's API usage into groups. Two of them are not created by an admin, the default workspace and the Claude Code workspace, and both matter to anyone watching costs.

**Where did the workspace named Claude Code come from?**
Anthropic made it automatically when the first member of the organization signed in to Claude Code with a Claude Console account. That member was added at once, and everyone who signs in later is added too. It holds Claude Code traffic apart from other API workloads.

**Can each engineer have a monthly spending ceiling?**
In the Claude Code workspace, yes. It is the only workspace with support for per-user monthly spend limits, so neither the default workspace nor a project workspace offers them.

**Can an admin limit how much rate-limit capacity Claude Code takes?**
Claude Code usage has separate rate limiting, and admins can cap its share of the organization's limits. The setting is under Rate limits in the Claude Console.

**Why do two reports label default workspace usage differently?**
They come from different APIs:

| API | Default workspace appears as |
| --- | --- |
| Usage and Cost Analytics API | Its `wrkspc_` ID |
| Legacy Usage and Cost API | `null` in `workspace_id` |

A dashboard built on the legacy reports that discards `null` rows would drop the default workspace's usage and cost.

**Can the default workspace be removed to simplify reporting?**
No. Every organization has one, and it cannot be deleted, archived or renamed.